The internal wiki at a trivia game studio has a fact card for every tool the team uses, and each card includes a row for how the vendor retains data. An engineer has just shipped an agent that hands thousands of quiz questions to helper agents for fact-checking, and that row is still blank.

Her agent uses dynamic workflows in Claude Managed Agents, a beta feature in which an agent writes a program that runs many agents and merges their results. The accurate entry is that the feature is not eligible for zero data retention (ZDR). A single exception is stated: self-hosted Managed Agents under Legacy ZDR. Both parts of that condition matter, so a deployment that isn't self-hosted, or isn't under Legacy ZDR, falls outside the exception. She can add one supporting detail to the card: sessions are stateful resources, and their transcripts persist until someone deletes them.